Kwame maintains a TypeScript service and wanted his agent to use everything whose name starts with `docs:`. He wrote a pattern for it, and now `query()` throws before any response arrives.

His option looked like this:

```typescript
const options = { skills: ["docs:*"] };
```

In the Claude Agent SDK, `skills` controls which Agent Skills (instruction packages in `SKILL.md` files) Claude can invoke. Starting with TypeScript Agent SDK 0.3.221, an invalid entry makes the SDK throw an `Error` that states the broken rule. For Kwame's entry the message reads:

```text
Invalid skill name "docs:*": wildcard-suffix names are not allowed; list each skill by its exact name.
```

The rejection happens before the Claude Code process starts, and earlier TypeScript versions didn't run the check. Kwame fixes it by listing each skill under its exact name, or by passing `"all"` if every discovered skill is acceptable.